**Cloud platforms get the time-estimate note too, right?**

Right. According to Anthropic's claude.com changelog entry of December 21, 2026, the feature is on for the Claude API and for cloud platforms alike. The note in question is a short addition that the API makes to the system prompt, telling Claude Opus 5.6 and Claude Sonnet 5.6 about how fast they write. Anthropic says this makes those two models' estimates of how long their own work will take closer to the actual time. Whether you reach Claude Opus 5.6 or Claude Sonnet 5.6 through the Claude API or through a cloud platform, the note is turned on.